**Parsing MCP results from new and old servers**

A Model Context Protocol (MCP) client has to know what kind of result it received before parsing it. Under protocol version 2026-07-28, every server is required (MUST) to state that kind in each result. Servers that implement an earlier protocol version leave it out, and in that case the client MUST handle the result as though the value were `"complete"`. The field that carries this information is `resultType`, part of the `Result` interface.